Arca Life Sciences, listed in the Claude marketplace as Arca FDA, Trials & PubMed, handles clinical research and literature search. It searches clinical trials on ClinicalTrials.gov, phase 3 trials among them. For biomedical literature it draws on PubMed and Europe PMC, including systematic reviews, meta-analyses, citation counts and open access papers. Its public health research includes CDC data.